Turning Opus down to low effort was not the cheaper route to a perfect score in the claims eval of "Cost Optimization on the Claude API," a Claude Cookbook notebook from August 9, 2026. With prompt caching, low-effort Opus reached 10/10 for about $1,205 per 10,000 tasks. An identical 10/10 in two trials was available for $526 to $548, under half as much, from cached Sonnet running at high effort.